Bakers at a San Diego bread-subscription service start at dawn, so the developer wants an agent to go over the day's orders at 4:30 local time. His draft converts that hour to UTC by hand, with a reminder to fix it when the clocks change.

A Claude Managed Agents scheduled deployment (beta header `managed-agents-2026-04-01`), which fires an agent on a recurring timer, makes the conversion unnecessary. Its `schedule` object has `"type": "cron"` and pairs a cron `expression` with an IANA `timezone`:

```json
"schedule": {
  "type": "cron",
  "expression": "30 4 * * *",
  "timezone": "America/Los_Angeles"
}
```

The expression is standard POSIX cron (`minute hour day-of-month month day-of-week`), matched against local wall-clock time. One minute is the finest granularity available, so a schedule cannot be set in seconds. Local times that don't exist on a spring-forward day are skipped, and times that occur twice on a fall-back day fire twice; 4:30 falls outside the risky 1-3AM window.